Someone pasted a signing secret into a shared chat at a car-wash booking company, and the on-call developer needs a fresh one tonight. His role can already edit the notification endpoint's settings, but the request for a new secret is refused. On Claude Platform on AWS, regenerating the signing secret of a Claude Managed Agents webhook has a dedicated IAM action, `RotateWebhookSecret`, which `UpdateWebhook` does not include. The six webhook routes map like this:

```text
GET    /v1/webhooks                                 ListWebhooks
GET    /v1/webhooks/{id}                            GetWebhook
POST   /v1/webhooks                                 CreateWebhook
POST   /v1/webhooks/{id}                            UpdateWebhook
DELETE /v1/webhooks/{id}                            DeleteWebhook
POST   /v1/webhooks/{id}/regenerate_signing_secret  RotateWebhookSecret
```

An administrator adds `aws-external-anthropic:RotateWebhookSecret` to his policy. The rotation, like every webhook call, is logged in CloudTrail as a Management event.